**Our automation always reuses the same bucket name. Will that work after a delete?**

*The pipeline tore down the S3 bucket behind an EFS workspace and is set to rebuild it with an identical name. The old entry still appears under Storage destinations in the Claude Console.*

Stop the pipeline before it rebuilds. With Enterprise Frontier Safeguards (beta), if you delete a customer-owned Amazon S3 bucket that a workspace has used, don't create it again under the same name while its storage destination is listed. Yours is still listed, so the rule applies.

Set up a new bucket with a new name instead. If the workspace was still using the deleted bucket and Anthropic has been unable to write for more than about an hour, tell your Anthropic account team at once.